**"No rule applies to a changed file"**

**No rule applies to a changed file**, or **No rule applies to** followed by a file's name in quotes, is a title that keeps the **Claude Approvals** check from passing on a GitHub pull request. Ask whoever maintains the policy file, `.claude/approvals.yml`, for a rule with no `if` that covers the file. Once that rule merges, rerun the Claude Approvals check.